**Q: What does the sample calendar agent in Anthropic's tool-use tutorial do with a tool name it doesn't recognize?**

It returns an error dict. The Python agent routes every call through one function, `run_tool(name, tool_input)`, which has a branch for each known tool and a fallback for any other name:

```python
def run_tool(name, tool_input):
    if name == "create_calendar_event":
        return {
            "event_id": "evt_123",
            "status": "created",
            "title": tool_input["title"],
        }
    if name == "list_calendar_events":
        return {
            "events": [{"title": "Existing meeting", "start": "14:00", "end": "15:00"}]
        }
    return {"error": f"Unknown tool: {name}"}
```

Creating an event yields an ID, a status and the title that was passed in, while listing yields an `events` array. Whichever dict comes back, including the error one, reaches Claude the same way: the loop serializes it with `json.dumps(result)` and uses that string as the `content` of a `tool_result` block.